A vendor of learning-management software wants its customer dashboards to include Claude Academy sign-ups next to other staff training. Before offering the add-on to everyone, the developer has to work out which customers can turn it on.

The Admin API has endpoints for Claude Academy enrollments, and availability depends on the customer's organization:

| Customer's organization | Enrollment endpoints |
| --- | --- |
| Claude Enterprise (claude.ai) | Available |
| Claude Enterprise with HIPAA readiness enabled | Not available |
| Claude Console (Claude Platform) | Not available |

The setup screen should therefore ask two questions: which type of organization the customer has, and whether HIPAA readiness is enabled on it. The add-on is shown only for Claude Enterprise organizations without that setting. The key matters as well, because Console and Enterprise organizations authenticate with different Admin API keys.